**Checking permission once and trusting every follow-up**

An administrator at a design agency, Greta, audits the team's Model Context Protocol (MCP) asset-export server. It verifies the caller when a long export starts. Later status checks and stop requests go through for anyone who supplies the job's ID.

The server uses the Tasks extension, `io.modelcontextprotocol/tasks`, in which `tools/call` can return a task handle for later polling. SEP-2663 (created 2026-04-27, Final) calls the relevant rule auth binding: servers MUST perform authentication and authorization checks on each task-related request, to ensure that the client has permission to access that task.

Greta asks the developers to run both checks in the handlers for `tasks/get`, `tasks/update` and `tasks/cancel`. Each time, the server must establish who the client is and whether it may access the task named by the `taskId`.